Reviewing an overnight agent run, an open-source maintainer would rather find a readable history of small commits, new files included, than one lump at the end. She has noticed that the Claude Code config in Anthropic's repository anthropics/cwc-long-running-agents already commits automatically and asks whether that is enough. The `Stop` hook, implemented in `.claude/hooks/commit-on-stop.sh`, commits tracked changes at session end. It covers tracked changes, and it acts when the session finishes. The project's CLAUDE.md, under the heading "Commit often," still tells Claude to do two more things itself: `git add` new files, and commit at meaningful checkpoints with descriptive messages. The maintainer can then expect the hook's closing commit alongside the checkpoint commits that Claude is instructed to make during the work.